To see every Anthropic Python SDK span printed in your console, three OpenTelemetry statements are enough: create the provider, attach a processor that holds a console exporter, then register the provider before the first call to be traced. The provider class is `TracerProvider` in `opentelemetry.sdk.trace`. The module `opentelemetry.sdk.trace.export` supplies the other two pieces, `SimpleSpanProcessor` and `ConsoleSpanExporter`.

```python
from anthropic import Anthropic
from opentelemetry import trace
from opentelemetry.sdk.trace import TracerProvider
from opentelemetry.sdk.trace.export import ConsoleSpanExporter, SimpleSpanProcessor

provider = TracerProvider()
provider.add_span_processor(SimpleSpanProcessor(ConsoleSpanExporter()))
trace.set_tracer_provider(provider)

Anthropic().messages.create(
    model="claude-opus-5-6",
    max_tokens=1024,
    messages=[{"role": "user", "content": "Hello, Claude"}],
)
```